**Q: What's the command for a completely unattended Claude Code run, and what do I have to set up first?**

The command is:

```bash
claude -p "<prompt>" --dangerously-skip-permissions
```

Isolation is required for this setup, so run it inside a container, a VM, or the sandbox runtime. On Linux and macOS, run it as a non-root user as well.

Skipping permissions doesn't approve absolutely everything. A few calls would still raise a prompt in this mode, and in a `-p` run like this one Claude Code denies them instead of asking. Also, Claude Code cloud sessions ignore this mode when it is set in a settings file, so configuration won't switch it on there.